**When the demand-letter triage checks our portfolio, closed matters count too, correct? I'd want old disputes with the same party to surface.**

Correct. The portfolio cross-check in the `/demand-received` skill of the claude-for-legal litigation-legal plugin counts closed matters because they inform pattern. Claude searches the matter log, `_log.yaml`, for three kinds of hit. A direct match is a matter with the same counterparty, where the slug matches the sender. A type match is a similar matter type with this counterparty in the past, and that is where the skill says closed matters count. Subject overlap covers matters that might be the same dispute, such as the same contract, the same product or the same project.